**Q: I'm the IT admin for our gateway deployment of Claude for M365. Users see "Failed to fetch" on an MCP connector, a few see "Load failed", and one sees "timed out". Are these three separate problems?**

All three messages mean that the browser gave the add-in no response, so work through the same four causes for each:

- **Blocked host:** your network allowlist needs the MCP server's host and also the host of its authorization server.
- **Missing CORS headers:** these are the headers that let a browser page call another origin. Compare the server with the add-in's CORS requirements for connectors.
- **An `http` address:** the add-in's page uses `https`, so the browser blocks requests to plain `http` endpoints.
- **A slow server:** "timed out" can also mean the server needed more than 15 seconds to answer.